The Canva MCP tools are what the canva-creator skill in Anthropic's small-business plugin points to when Cowork's Canva connector is used instead of direct REST calls. The skill's reference maps four of them:

| MCP tool | Returns |
|---|---|
| `export-design` | Permanent download URL, safe to embed |
| `get-design-thumbnail` | Per-page thumbnail URL, more stable than the autofill response but not permanent |
| `get-design` | Metadata only: title, owner, page count, thumbnail |
| `upload-asset-from-url` | `asset_id`, one URL per call |